`research-start`, a skill in Anthropic's legal-clinic plugin for law school clinics, carries the heading "Roadmap, Not Research". It gives students unverified leads in place of finished research and describes that choice in these words: "This is a pedagogical safeguard, not just an ethical one." In the skill's view, students still learn to research, and the only change is that they start from a better place.